**Q: Before I click install: what exactly does the Claude GitHub App get write access to, and what is read-only?**

The Claude GitHub App, which the Claude Code GitHub Action shares with other Claude features such as Code Review, requests fifteen permissions in two groups.

**Read and write (nine):** Actions, Checks, Contents, Discussions, Issues, Pull requests, Repository creation, Repository hooks, and Workflows.

**Read only (six):** Administration, Dependabot alerts, Members, Merge queues, Metadata, and Statuses.

So the app can view Administration and Members but has no write access there. Installing grants the whole list at once, since GitHub offers no way to accept only part of it. The set may also change later, in which case GitHub asks the owner to approve any new permission.